**Q: Our Claude API agent chains lots of tools and it's slow and token-hungry. What would programmatic tool calling actually buy us?**

Two things: lower latency and lower token consumption. With programmatic tool calling, Claude writes code that calls your tools from a code execution container. Latency falls in multi-tool workflows because the model isn't invoked again between each call. Token use falls because the code can filter or process tool data before any of it enters the model's context window, so a large result can be cut down to the part that matters. The feature needs the code execution tool at version `code_execution_20260120` or later and a supported model, for example `claude-sonnet-5-6`.